**Missing variables inside a Claude Code Bash command**

A Bash command or hook started by Claude Code v2.1.251 or later may find `NPM_TOKEN` or `DB_PASSWORD` gone, since those names resemble credentials. A password-bearing `DATABASE_URL` disappears too, judged by its value, along with `ANTHROPIC_API_KEY`, `AWS_SECRET_ACCESS_KEY`, and `CLAUDE_CONFIG_DIR`. Registry addresses get milder handling: `PIP_INDEX_URL` and `NPM_CONFIG_REGISTRY` arrive as URLs without their username and password when they contained a password. This pattern is the work of the subprocess environment scrub, which is active when `CLAUDE_CODE_SUBPROCESS_ENV_SCRUB` is `1`.